Output tokens do double duty in a Claude app: they contribute to cost, and they contribute to how long a response takes. When a reply is streamed, its tokens are latency that the user perceives directly. Prompting Claude to write fewer of them is consequently a speed lever as well as a savings lever. For latency-bound products, where response time is the limiting constraint, output-token prompting rises in priority among the available prompt edits.